**Q: Getty Images in Claude: can I check usage restrictions before downloading?**

You can, according to the Claude marketplace listing for the Getty Images MCP server. The listing calls this feature "Review licensing before you commit" and says the server shows usage rights and restrictions for any image or video directly in the conversation. The stated purpose is that you know what is cleared to use before you download a file. The claim covers both stills and video. Access to the server depends on having an existing Getty Images Premium Access subscription or Editorial Subscription permission.